Some tasks should happen in a person's own Chrome and not in the separate built-in browser panel of the Claude desktop app. A task running in Claude on the web or in the desktop app can operate there through a browser extension, and that one extension also brings Claude up alongside whichever page is currently open. The extension's name is Claude in Chrome.